**A helper method that closes its client too soon**

Picture a Java method that starts an asynchronous Claude API request, closes the client and returns the future to its caller. The request may not be done at the moment of closing. The Anthropic Java SDK needs these steps in another order: let outstanding async calls finish first, and close the client after that. When the close comes earlier, a call still in progress can fail with `RejectedExecutionException`.